Amara, a nurse who uses Claude to plan study sessions for a certification exam, owns one mobile phone. She is starting a fresh Claude account under a new email address, because the address on an existing account can't be changed at this time. Her phone number is already attached to the old account, and she wants to verify the new one with it.

The fix is a request to Claude's Support team to unlink the phone number from the old account. Amara writes to Support from an address she can access, adds the old account's email address in 'cc', and asks for the number to be unlinked. She should take care of this before deleting the old account; deletion comes after any paid Pro or Max plan is cancelled and the number is unlinked.